When an OAuth-protected Model Context Protocol (MCP) server stops accepting your login in Claude Code, you can restore access from inside a session by signing in again. This takes three steps: open your server list, pick the affected server, and choose to sign in from the menu shown for it. The command that opens that server list at the Claude Code prompt is `/mcp`.